**Years ago we registered a callback at `auth.example.net`, figuratively speaking, and we've since proven `example.net`. Our homepage is on `example.com`. Will adding `sso.example.net` to the live Sign in with Claude app put us in the review queue?**

It won't. In the Sign in with Claude beta, a live OAuth app can add a redirect URI with no review when the URI falls under the same proven domain as either the homepage or a redirect URI that is already registered. Your existing `auth.example.net` URI makes `example.net` qualify, and a proven domain covers its subdomains.

Skipping review doesn't skip proof, though. The new URI has to be on a proven domain, which yours is, and so does the homepage. Confirm that `example.com` has been proven through its DNS TXT record before making the edit.